**Q: A colleague told me Claude's Elastic Cloud Serverless plugin is just a search box over our indices. Is search all it does?**

No, its described scope is wider than search. According to its listing in the Claude marketplace, the Elastic Cloud Serverless plugin lets you do six named things through Claude: run ES|QL queries, explore indices, investigate logs, manage cases, create visualizations and orchestrate workflows. The listing ends that list with "and more," so it does not present the six as complete. Searching is part of it, since the plugin connects Claude to an Elastic Cloud Serverless project for natural-language search and analysis, but case management, visualizations and workflows go beyond lookup.